**Q: Two or three betas in one Claude API call: one header or many?**

Either works on the Claude API. The compact form is a single `anthropic-beta` header with the feature names separated by commas:

```http
anthropic-beta: feature1,feature2,feature3
```

Repeating the header gives the same result, since the Claude API reads all of the `anthropic-beta` headers on a request:

```http
anthropic-beta: feature1
anthropic-beta: feature2
anthropic-beta: feature3
```

Here `feature1` through `feature3` stand for the exact beta names you want. The equivalence is a property of the Claude API. Claude Models on Google Cloud (Google managed) reads just one such header, so use the comma-separated form there.